**Q: If I set up automated testing for my Claude prompts, what can I concretely do with it?**

That kind of testing is called prompt evaluation, and it gives you three capabilities:

- **Testing against expected answers.** You check what the prompt produces against the answers you expect.
- **Comparing versions.** You measure different versions of the same prompt against each other.
- **Reviewing outputs for errors.** You go through the outputs to find mistakes.

Say you have rewritten a prompt and are unsure whether the new draft beats the old one. With an evaluation you can test both against your expected answers, compare the results, and inspect the outputs for errors, so the choice rests on objective metrics.